The `/auth/zoom` route opens the Express.js example of Zoom User OAuth 2.0 in the REST API authentication guide of the Zoom plugin, which lives at partner-built/zoom-plugin in Anthropic's knowledge-work-plugins repository. The app requires `express`, `axios` and `crypto`. This route creates a random `state` string, keeps it in the session as `req.session.oauthState`, and sends the browser to Zoom's authorization page with four query parameters: `response_type=code`, `client_id`, `redirect_uri` and `state`.

```javascript
app.get('/auth/zoom', (req, res) => {
  const state = crypto.randomBytes(16).toString('hex');
  req.session.oauthState = state;
  
  const authUrl = new URL('https://zoom.us/oauth/authorize');
  authUrl.searchParams.set('response_type', 'code');
  authUrl.searchParams.set('client_id', ZOOM_CLIENT_ID);
  authUrl.searchParams.set('redirect_uri', REDIRECT_URI);
  authUrl.searchParams.set('state', state);
  
  res.redirect(authUrl.toString());
});
```